A platform engineer at a logistics firm maintains a shared HTTP wrapper that sets headers for every outgoing call. A colleague now needs to attach shipping manifests to Managed Agents sessions and asks which header values the wrapper should send.

The call in question is the Claude API's Add Session Resource endpoint, `POST /v1/sessions/{session_id}/resources`, which adds a previously uploaded file to a session. It is a beta endpoint. Anthropic's example requests for it carry two identifying headers, a version and a beta name:

```bash
-H 'anthropic-version: 2026-10-21' \
-H 'anthropic-beta: managed-agents-2026-04-01' \
```

The same two values appear in the examples for api.anthropic.com, Claude Platform on AWS and Google Cloud (Anthropic managed). The engineer can therefore give the wrapper one pair of values, `2026-10-21` and `managed-agents-2026-04-01`, to match the examples on all three.